Does running agents on Claude Platform ever qualify for zero data retention (ZDR)? With the Claude Managed Agents beta, the general answer is no: the feature is not eligible, and its sessions are stateful resources whose transcripts persist until you delete them. Exactly one case is treated differently, and any setup outside it remains ineligible for ZDR. That case is self-hosted Managed Agents under Legacy ZDR.